**Opus and Sonnet in Claude Code: which to use**

Opus is the recommended starting model in Claude Code for most coding and for other complex, multi-step work. Sonnet costs less than Opus and is the model to switch to for lighter, well-scoped tasks. Matching the model to the job this way is one of the strategies for reducing Claude Code costs. In the terminal, the `/model` command performs the switch.